**Two jobs, two levels of permission**

A solar installation firm is setting up two automations. A nightly job copies Claude's current host rules into a dashboard, and a deployment script adds or removes rules when a vendor changes. The developer has to tell the administrator what each key must be allowed to do.

Those rules are domain entries in a Claude Tag Bundle, each allowing or blocking Claude's requests to the hosts that it names. The Claude Tag API, a beta for Claude Enterprise organizations only, uses an Enterprise Admin API key stored in `ANTHROPIC_API_KEY`. The scope depends on the operation:

- The nightly job only reads entries, so its key needs `read:claude_tag`.
- The deployment script makes changes, so its key needs `write:claude_tag`.

Scopes alone aren't the whole checklist, since they come in addition to the general Claude Tag API prerequisites.